**The file step that agent developers often skip**

Many developers building agents with Claude miss a critical step because it looks too obvious to plan for: checking what is already in a file before changing it. Claude can't properly modify code until it understands what exists there, so a read has to come ahead of the edit. This ordering carries the general idea of observing the environment, called environment inspection, over to file operations, where it is known as reading before writing.